A finance director has a quarterly report and an hour before a board call. She wants to pull out the main figures, see them charted, and ask follow-up questions, and she wonders whether the app her team installed covers the whole sequence.

The Claude Financial Data Analyst, a quickstart in Anthropic's claude-quickstarts repository, describes three kinds of task that match her steps. Data extraction and analysis covers uploading financial documents, extracting key metrics, and analyzing trends and patterns. Visualization creation covers generating charts from the data, customizing them, and comparing multiple metrics. Interactive analysis covers asking questions about the data, requesting specific visualizations, and getting detailed explanations.

In practice she would upload the report, ask in the chat for its key metrics, request a chart comparing several of them, and then ask for an explanation of a trend she notices.